# Pre-launch checklist for an agent on the Claude Messages API

Work through these items before shipping an agent that uses tools. They concern `stop_reason`, the field in which each successful Messages API response states why Claude stopped generating.

- [ ] **Success is not assumed to mean a usable answer.** Error handling catches requests that could not be processed. A separate check reads `stop_reason` and chooses among using the response, continuing, retrying and falling back to another model.

- [ ] **Paused server-tool loops are continued.** `pause_turn` appears when a server-tool loop has hit its iteration limit. The agent returns the assistant content to the API so that the work proceeds.

- [ ] **Refusals have a route.** `refusal` means Claude declined to respond. The agent inspects `stop_details` and repeats the request on a fallback model.

- [ ] **Schema failures execute nothing.** Rarely, the output fails to match the supplied schema and the response reports `schema_enforcement_failed`. The agent throws that response away, and none of its tool calls are run.

- [ ] **Tool results travel alone.** No text block follows a `tool_result`. Text in that position establishes a rhythm of user input after each tool use, and Claude follows the rhythm by ending its turn, which can produce an empty `end_turn` response. In Python, for a request to `claude-opus-5-6`, the message looks like this:

```python
messages.append({
    "role": "user",
    "content": [
        {"type": "tool_result", "tool_use_id": "toolu_123", "content": "6912"}
    ],
})
```

- [ ] **The team knows whether Resumable Messages is on.** Under this beta feature one turn can span several requests, and `pause_turn` and `refusal` are among the values that follow its procedure in place of the handling listed above.